# How to Find the Zoom Classic Scope for a Read API

The oauth skill of the Zoom plugin for Claude (anthropics/knowledge-work-plugins) includes a reference of Zoom's classic OAuth scopes, the named permissions associated with particular APIs. These steps help to locate the scope for a report or a Zoom Rooms lookup.

1. **For meeting reporting, check `report:read:admin`.** Its description reads "View report data". It lists Get meeting reports, Get meeting detail reports, Get meeting participant reports, Get meeting poll reports, Get meeting Q&A report, Get meeting survey report, Get a meeting activities report and Get history meeting and webinar list.

2. **For usage, operations or billing reports, stay on the same scope.** Billing reports and billing invoice reports are there. So are reports on daily usage, active or inactive hosts, sign-in/sign-out activity, operation logs, telephone, cloud recording usage, remote support and upcoming events.

3. **If the API name contains ZVA, move to `zva_report:read:admin`.** This scope, "View zva engagements", is associated with the APIs that get ZVA engagements, transcripts, surveys, query details and variable details.

4. **For Zoom Rooms lookups, compare both lists before relying on `room:master`.** That scope concerns sub accounts' Zoom Rooms, and it omits several APIs that `room:read:admin` has. Examples are Get Zoom Room sensor data, List all Zoom Room Tags and List released workspaces by timeout. The calendar lookups (List calendar services, List calendar resources by calendar service and Get a calendar resource by ID) also appear under `room:read:admin` and not under `room:master`, and the same is true of the Zoom Rooms background image library APIs.